Tier 1 ("fully supported") in SEP-1730, the Model Context Protocol (MCP) SDK tiering proposal created on 2025-10-29, sets two requirements for protocol support. The SDK must pass all conformance tests, and it must implement new protocol features before the new spec version is released. Between the Release Candidate and the release of the new protocol version there is a two-week window. SEP-1730 has Final status and records the accepted design; the current MCP specification is authoritative for anything changed since.